**Finding the folder that belongs to one conversation**

Yuki asked Claude to produce a report last week and now wants to find the file on disk. She opens the app's data folder and sees short names made of letters and digits, with nothing that resembles the task's title.

In Claude Desktop on third-party (3P), each task or Chat conversation that runs on the device has a working directory. It sits beside the session's `local_<uuid>.json` file, under `local-agent-mode-sessions/` in the application-data directory. A new session's directory takes the first eight characters of the UUID as its name:

```text
local_9f8e7d6c-5b4a-4c3d-9e1f-0a1b2c3d4e5f.json
9f8e7d6c/
```

If that name was already in use, or an earlier version of Claude Desktop created the directory, it is named `local_<uuid>/` instead. Once Yuki has the right directory, she looks in its `outputs/` subdirectory, which holds files that Claude creates.